**Q: When the claude-agent-sdk-demos Excel agent types a number from a filing straight into a financial model, is it supposed to say where the number came from?**

Yes. The demo's `xlsx` skill requires hardcoded values in financial models to be documented, either in a comment or, if the value is at the end of a table, in the cells beside it. The format is:

```
Source: [System/Document], [Date], [Specific Reference], [URL if applicable]
```

Two of the skill's examples show how it is filled in:

- "Source: Company 10-K, FY2024, Page 45, Revenue Note, [SEC EDGAR URL]"
- "Source: Bloomberg Terminal, 8/15/2025, AAPL US Equity"

The second example has no URL, since that part is included only when applicable.